**`cache_creation_input_tokens` for a tool list, then `cache_read_input_tokens`**

`cache_creation_input_tokens` is the Claude Messages API usage field that reflects the token count of all tool definitions on the first request whose last tool carries `"cache_control": {"type": "ephemeral"}`. That request writes the definitions to the prompt cache. Later requests made within the cache lifetime read them back, and the same tokens are then reported under `cache_read_input_tokens` instead.